Adding hosts to a Claude Managed Agents (beta) environment with `limited` networking means using the field name that the SDK language expects. The list matters for agents that use web search or web fetch, since both are subject to it. A Go or C# developer writes `AllowedHosts`. Someone working in PHP or Java writes `allowedHosts`. Outside those four languages, the name is the underscored `allowed_hosts`.